**We never set up the Compliance API. Can Access Transparency events be read some other way?**

The Compliance API is how you receive them. Access Transparency, which records views of your covered content by Anthropic personnel for eligible customers, delivers its `anthropic_access` activities to the Compliance API Activity Feed. Since the Compliance API is off for your organization, you need to turn it on and create a key before you can read them. An organization that already uses the Compliance API has less to do: the events show up in its existing feed under its existing Compliance Access Key, with no new endpoint or credentials, and its current audit, export and SIEM integrations still apply.